A novel-drafting assistant tracks how many tokens are spent when long conversations get compacted, broken down by model. Its dashboard query dates from the beta of Claude's OpenTelemetry export, and the developer is updating it as part of leaving the beta.

The Claude API emits spans, records of the work it runs, to the observability platform set up as a destination. The old query reads the model and token usage from `anthropic.compaction` spans, which represent a compaction. To migrate, it should read them from the `anthropic.model_request` spans nested under those compaction spans:

```
anthropic.compaction
  anthropic.model_request   <- read model and token usage here
```

The nesting matters for the filter. The rewritten query keeps only the `anthropic.model_request` spans that sit under an `anthropic.compaction` span, so that it measures compaction alone, and takes the model and token usage from them.